**A mixed audience for an organization's plugin**

Some organizations on Team or Enterprise plans have two groups who need the same in-house plugin. One group works in claude.ai chat and Cowork. The other group is developers running Claude Code sessions that are not synced from any claude.ai account. Covering both calls for a two-route rollout: organization settings on claude.ai for the first group, combined with Claude Code managed settings for the second.